**The 45-minute wait for cloud reviews in Claude Code**

Forty-five minutes became the longest that Claude Code would wait for a long-running cloud review in version 2.1.260, which shipped on September 3, 2026. That figure replaced an earlier limit of 30 minutes, adding 15 minutes. The longer wait applied to the command-line form, `claude ultrareview`, and equally to the slash command `/ultrareview`.